**`build-zoom-virtual-agent`** is a skill in the Zoom plugin, a partner-built Claude plugin kept in Anthropic's GitHub repository anthropics/knowledge-work-plugins. It is invoked as `/build-zoom-virtual-agent` and serves as a reference skill for Zoom Virtual Agent. Its description says to use it after routing to a virtual-agent workflow, for web embeds, Android or iOS wrapper integrations, knowledge-base sync, lifecycle handling or troubleshooting. The frontmatter of its SKILL.md file begins:

```yaml
name: build-zoom-virtual-agent
description: "Reference skill for Zoom Virtual Agent. Use after routing to a virtual-agent workflow when implementing web embeds, Android or iOS wrapper integrations, knowledge-base sync, lifecycle handling, or troubleshooting."
```